**Open Diff Before Edit in Claude Code for VS Code**

Open Diff Before Edit is a setting for the new look of Claude Code in VS Code, added in version 2.1.361 on January 6, 2027. It affects where you review Claude's edits. Turn it off, and you review them in the permission request instead of in a diff tab.